**What the operator service account can do after `disable_operator_only_auth` is on**

Managing user profiles still works for the operator service account once `disable_operator_only_auth`, the setting that requires a customer's own access token for billing, is on. So do requests at your own expense. What fails in Linked billing (Claude Platform OAuth, beta) is billing a linked customer with `bill_to: "user_profile"` from the service account alone. Because that customer continues to show as **Linked**, monitor your logs, where the refusal appears as `403 user_profile_not_billable`.